**Q: Hi all! I noticed the word "ultrathink" turns rainbow in my VS Code chat box now. What does it do there, and can I switch the keyword off?**

Both answers come from Claude Code 2.1.316, released October 31, 2026. That version changed the `ultrathink` keyword in VS Code to run its turn at `xhigh` effort and to show in a rainbow in the chat box, matching how it works in the terminal. So the color signals that the keyword was recognized, and that turn uses the `xhigh` effort level. The same version added the `CLAUDE_CODE_DISABLE_ULTRATHINK` environment variable, which turns the `ultrathink` keyword off.